"Address view sprawl across tools and servers" is a workstream of the MCP Apps Working Group, the group responsible for the official extension for interactive user interfaces over the Model Context Protocol (MCP). It tackles the problem through reusable and independent views. The charter (initial version 2026-05-21) lists it as In Progress, with @mstoiber-oai, @idosal and @liady as its champions.